**Questions and answers: null values in a Claude Messages API response**

These answers cover nullable fields in the response of `POST /v1/messages`.

*Does a fetched web document always have a title?*
No. The `document` block inside a `web_fetch_result` has a `title` that is a string or null, and a `citations` configuration that can also be null. When the configuration is present, `enabled` defaults to false. The `source` is not nullable: it is a base64 PDF (`type: "base64"`, `media_type: "application/pdf"`) or plain text (`type: "text"`, `media_type: "text/plain"`), each with `data`.

*Which text editor result fields can be null?*
In `text_editor_code_execution_view_result`, those are `num_lines`, `start_line` and `total_lines`, while `content` is a string and `file_type` is `"text"`, `"image"` or `"pdf"`. In `text_editor_code_execution_str_replace_result`, all of `lines`, `new_lines`, `new_start`, `old_lines` and `old_start` are nullable. The `is_file_update` field of `text_editor_code_execution_create_result` is a plain boolean.

*Can a tool search error arrive without a message?*
Yes. A `tool_search_tool_result_error` may have a null `error_message`. Its `error_code` is one of `invalid_tool_input`, `unavailable`, `too_many_requests` or `execution_time_exceeded`.

*Do a null `diagnostics` and a null `cache_miss_reason` mean the same thing?*
They do not. The `diagnostics` field holds request-level diagnostics, and it is null if the request supplied no `diagnostics` or if no prompt-cache divergence was detected. The nested `cache_miss_reason` explains why the prompt cache could not fully reuse the prefix from the request that `diagnostics.previous_message_id` identifies. A null there marks a pending diagnosis, because the background comparison had not completed when the response was serialized.